**Our little support bot sends the same product manual, about 50KB of text, to Claude with every single question. It feels wasteful to pay for that over and over. Does the Claude API have something for this?**

Yes: prompt caching, which is built for repeated context like your manual. Put the large document in the `system` prompt, reuse it across requests, and enable caching. In the TypeScript SDK that looks like this:

```typescript
const response = await client.messages.create({
  model: "claude-opus-5-6",
  max_tokens: 16000,
  cache_control: { type: "ephemeral" },
  system: manualText, // the 50KB manual
  messages: [{ role: "user", content: "How do I reset the device?" }],
});
```

You pay full cost the first time, and subsequent requests are cheaper for the cached portion.